A shopping or merchant agent built on anthropics/commerce-agents can offer as many as four tappable chips per turn, and a tapped one becomes the user's next message. Under host approval, the merchant prompt rules out any chip that approves or applies. Built-in components and extensions have no chips in their own payloads. All chips travel through a single tool, called alongside the turn's final component in the same round, or alone if the turn shows no component: `present_suggestions`.